A fitness-coaching app's backend sets its beta headers by hand through one shared helper. Sessions on the Claude API start fine, but the new call that creates long-term notes for each athlete fails with a `400`. The developer had simply appended a second beta value to the existing one.

That combination is the cause. The notes are memory stores, a beta Claude Managed Agents feature for information that outlasts a session. Memory store requests use the `agent-memory-2026-07-22` beta header, and sending it together with `managed-agents-2026-04-01` on such a call returns a `400` error.

The fix is a swap, not an addition: on memory store calls, replace `managed-agents-2026-04-01` with `agent-memory-2026-07-22`. Session endpoints keep `managed-agents-2026-04-01`. The same error applies on Claude Platform on AWS and on Claude Models on Google Cloud (Anthropic managed). Amazon Bedrock is the exception: memory store requests there use `managed-agents-2026-04-01`, and `agent-memory-2026-07-22` must not be sent.